Ratio normalization is the default method that the trade-study-report skill in Anthropic's Claude for Manufacturing plugin uses to put a measured criterion on a comparable scale. The formula depends on the criterion's direction:

- lower-is-better: `best ÷ value`
- higher-is-better: `value ÷ best`

The skill chooses this method so that proportions survive. Claude is told to name the method on the table, to use a different one only where the user asks for it, and to say which one it used.